An antibody engineer who recently moved to small designed proteins notices that every helical candidate on her screen is acidic. Her antibody experience tells her to expect basic molecules, and she suspects a fault.

The binder-gauntlet back-tests, published in Anthropic's anthropics/life-sciences repository, show why the contrast is expected. Using computed isoelectric points (pI), they found that nine of the ten antibody-derived reference proteins were basic, at pI 7.9–9.2, with brolucizumab at 4.9 the exception. Anakinra, ecallantide, desirudin and every de novo or scaffold reference were acidic, at pI 4.04–6.75. The back-tests page says a helical de novo panel will usually sit with the acidic group.

Her designs are therefore best compared with that acidic group. The page points her attention elsewhere: to designs beyond every reference on fraction of charged residues or on the size of a charged surface region.